**Troubleshooting: `egress-check.sh` exits with status 2**

*Applies to:* the egress check script for self-hosted Claude Code runners that use the self-hosted Agent Proxy (public beta). The script tests the egress rule that limits a runner's network access.

*What the status means:* a completed run prints one `PASS` or `FAIL` line per check, then exits 0 if all passed or 1 if any failed. Status 2 signals a setup problem instead, and the message names it.

**`Set <name>`, such as `Set UPSTREAM`.** One of the values at the top of the script has the wrong format. They are `PROXY_HOST`, `PROXY_PORT`, `API_IP`, `DNS_IP`, `UPSTREAM`, `NODE`, `KUBE_API`, `LOCAL_SSH` and `DIRECT_API_OPEN`. The template fills in `PROXY_PORT=8443`, `LOCAL_SSH='127.0.0.1 22'` and `DIRECT_API_OPEN=no`, and the rest contain placeholders to replace.

**`Set NODE: fix <address>. Only fe80:: addresses end in an interface, such as %eth0, and it must exist here`.** An `fe80::` address lacks its `%` suffix, another address has one, or the named interface doesn't exist where the script runs. Use the pod's or container's interface name:

```bash
NODE='10.0.0.5 fd00::5 fe80::1%eth0 10250'
```

**`Install <program>`.** The script needs `curl`, `getent`, `openssl`, `ping` and `timeout`. For `Install ping`, add `iputils-ping` to the runner image; the example runner image ships without `ping`.

**`Set TMPDIR to a folder where a copy of ping can run`.** The script copies `ping` into a temporary folder, because a copy carries no file capabilities and can start without privileges. The folder is created under `TMPDIR`, which the script sets itself:

```bash
export TMPDIR=/tmp
```

If the copy can't run under `/tmp`, point that line at a folder where it can.